**Q: Our top-ranked policy only adds a request header. The second policy has its own inference provider connection. I assumed people in both groups would use the second connection plus the header, but they don't. Is this a bug?**

No, that is how the Enterprise Admin Console for Claude Desktop 3P resolves connections. A user with several per-group permission policies gets the connection of the highest-ranked policy that sets **Inference provider** or any other connection setting, and a request header counts as one. Your first policy sets a header, so it decides: users in both groups get the organization-wide connection with that header. They get none of the second policy's connection or model settings. To give them the second policy's connection, drag that policy above the first in the ranking.